The Claude Compliance API's beta endpoint `GET /v1/compliance/organizations/{org_uuid}/user_preferences` withholds both preference values, "Instructions for Claude" and Cowork "Global instructions", for certain members whose personal account was subject to a domain claim. Withholding applies if the member chose to start fresh or did not respond to the claim by its deadline. It also covers text the member saved later. The endpoint treats such a member as having set neither value.